# Timeline: from checkout to a weekday run of the daily-brief agent

This timeline follows the daily-brief quickstart, a Claude Managed Agents scheduled deployment in anthropics/claude-quickstarts that posts a short brief drawn from Slack and GitHub. The settings shown come from `agents/daily-brief/deployment.md`.

**At checkout.** The deployment has no vault attached. A vault is the credential store, and `vault.yaml` defines one for the Slack and GitHub credentials. The file reads `vault_ids: []` because deployments take vault IDs rather than a reference to a file.

**During setup.** `ant apply` creates the vault. Then `agents/setup.sh` copies the ID from `claude-lock.json` into `vault_ids`.

**On a weekday at 07:32.** The cron schedule fires:

```yaml
schedule:
  type: cron
  expression: "32 7 * * 1-5"
  timezone: America/New_York
```

The `timezone` value here governs the moment of firing.

**As the run begins.** The agent receives the body of `deployment.md` as its first message. The zone to use for dates comes from this message, which names America/New_York as the reader's time zone and asks for every date to be worked out in it.

**While the run proceeds.** Spending is bounded by the deployment's budget:

```yaml
budget:
  type: limit
  max_list_cost:
    amount: "500"
    currency: USD
```

The amount is written as a string and counted in cents. The value "500" therefore sets a cap of $5.00, and that cap applies per run.